**Passing a version, beta values or a workspace ID when archiving an agent**

A request that archives a Managed Agents agent through the Claude API can carry a version, a list of beta values and a workspace ID as headers. The version string goes in `anthropic-version`, the array of `AnthropicBeta` values goes in `anthropic-beta`, and the workspace ID string goes in `anthropic-workspace-id`. These are the three optional headers defined for the beta Archive Agent endpoint, `POST /v1/agents/{agent_id}/archive`.